Conversion has three baseline elements in the claim-chart skill's element templates, part of Anthropic's litigation-legal plugin, with Restatement (Second) of Torts § 222A as the cited authority. The first is the plaintiff's ownership or right to possession of the property at the time of conversion. The second is the defendant's wrongful act, described as an exercise of dominion inconsistent with the plaintiff's rights. The third is damages. The jurisdiction's pattern jury instruction or statute overrides this baseline and should be checked before mapping.